A system card exists for Claude Haiku 4.5, the Haiku model released on October 15, 2025. It records the safety evaluations of the model and the decisions taken about deploying it. Anthropic hosts the document on its own website, at https://www.anthropic.com/claude-haiku-4-5-system-card, whereas reference pages such as Pricing and Model deprecations live under platform.claude.com. It is distinct from the system prompt, which is what Claude Haiku 4.5 uses on claude.ai and the Claude apps.